"Were these two even working equally hard?" asks a developer at a podcast-hosting company, looking at Anthropic's defect-search results for Claude Sonnet 5.5 and Claude Haiku 5.5. She plans to rerun the comparison on her own code.

The setting in question is effort, a lever that trades cost for intelligence. In that benchmark, both models ran at their defaults, and the defaults differ: `high` for Claude Sonnet 5.5 and `medium` for Claude Haiku 5.5. This held whether the model worked alone or as a subagent under an orchestrator, so the gap in mean F1 alone (0.760 against 0.577) compares two different effort levels.

Thinking stayed at the Claude Managed Agents platform default, which is on, with the model deciding when to think. To match Anthropic's conditions, she keeps each model at its default effort and leaves thinking unchanged.